In Anthropic's single-agent-loop-kit, the first fold (turning a subagent into a skill and tools) has a second effect: the router becomes the main agent. From then on it may answer the user and call tools itself, so its "never answer, always delegate" rules are taken out. The kit treats that removal as belonging to the same change as the fold, scored in the same eval run.